**An SSH program installed per user on Windows**

A platform engineer's company installs its SSH client in each user's local app data folder on Windows. She wants Claude Desktop, run as a third-party (3P) deployment on the company's own provider setup, to use that copy.

The beta 3P setting `sshClientPath` allows it. Claude Desktop v4.4212.0 (2026-10-29) changed the setting on Windows to accept a path starting with `%LOCALAPPDATA%\`, under three conditions:

- Machine-wide policy (HKLM) sets the path.
- The transport is `sshTransport: system-openssh`.
- Claude does not run as administrator.

The option carries a risk that she has to weigh first. Whoever replaces a program in that location can see SSH passwords and get around `sshHostAllowlist`. If she accepts that, she sets `sshClientPath` through HKLM policy together with `sshTransport: system-openssh`.